**Nested fields in TRES organization settings**

The `tres-settings-management` skill in the TRES Finance plugin for Claude Code lists five organization settings fields that return objects or lists rather than scalars, so a query must include their sub-fields:

- `peggedStableCoinsToFiat` (`assetName`, `currency`): stablecoins treated as equivalent to fiat.
- `pricingApiSourcePerAsset` (`assetName`, `pricingApiSource`): custom pricing source per asset.
- `netsuiteCurrencySymbolToInternalId` (`currency`, `internalId`): NetSuite currency mapping.
- `simpleMatchingStrategies` (`beforeRange`, `afterRange`): reconciliation time windows.
- `proofOfFunds` (`organizationName`): proof of funds client config.